**Dynamic workflows in Claude Code**

Dynamic workflows are a Claude Code extension feature that runs many subagents from one script. A subagent is an agent that runs its own loop in isolated context, separate from your main session. With a dynamic workflow, Claude writes the script, the script runs the subagents, and one result is returned. The feature has its own guide covering setup instructions, examples, and configuration options.